**Questions and answers on the levels of the Zoom Windows Meeting SDK**

These answers follow the singleton hierarchy guide in the partner-built Zoom plugin, which is part of Anthropic's knowledge-work-plugins repository on GitHub. The guide lays out the SDK as a tree of singletons, and a leaf is an interface with no children.

*Where does the tree begin?*
It begins at Level 0, with the global factory functions in `zoom_sdk.h`. The guide calls the complete hierarchy 4 levels deep.

*Which services are at Level 1?*
There are five. They are `IAuthService`, `IMeetingService`, `ISettingService`, `INetworkConnectionHelper`, which is a leaf, and `ICustomizedUIMgr`, which serves Custom UI Mode.

*Which interfaces are at the deepest level?*
Level 4 contains only `IBatchRequestContactHelper` and `IBatchCreateBOHelper`. The first hangs from `IPresenceHelper`, which is under `INotificationServiceHelper` and, above that, `IAuthService`. The second hangs from `IBOCreator`, which is under `IMeetingBOController` and, above that, `IMeetingService`.

*Does the settings branch go below Level 2?*
It does not. `ISettingService` exposes seven contexts and each is a leaf: `IAudioSettingContext`, `IVideoSettingContext`, `IShareSettingContext`, `IRecordingSettingContext`, `IGeneralSettingContext`, `IStatisticSettingContext` and `IWallpaperSettingContext`.

*What is found under `ICustomizedUIMgr`?*
Three Level 2 objects are listed: `ICustomizedVideoContainer`, `ICustomizedShareRender` and `ICustomizedImmersiveContainer`. Each is labelled factory-created.